**I just created my first user profile and have an ID starting with `uprof_`. Could someone show a minimal Python call to Claude Opus 5.5 through Amazon Bedrock that uses it?**

For Claude in Amazon Bedrock (`bedrock-mantle`), import `AnthropicBedrockMantle` from `anthropic`, give it a region, and pass the ID as `user_profile_id` to `client.messages.create(...)`:

```python
from anthropic import AnthropicBedrockMantle

client = AnthropicBedrockMantle(aws_region="us-east-1")

message = client.messages.create(
    model="anthropic.claude-opus-5-5",
    max_tokens=1024,
    messages=[{"role": "user", "content": "Hello, Claude"}],
    user_profile_id="uprof_011CZkZCu8hGbp5mYRQgUmz9",
)

print(message)
```

Replace the sample ID with yours. The latest version of this client puts the ID in the request body, which is what attributes the request to that end customer on Bedrock. The AWS account sending the request must first be linked to the organization that created the profile.